Every night, a game studio's build engineer, Farouk, leaves Claude Code working with nobody at the keyboard. His worry is a risky delete command: if Claude Code stops to ask about it, the whole job could sit idle until morning.

Claude Code 2.1.281 addressed this case. In `--dangerously-skip-permissions` and in auto mode, the dangerous `rm` prompt now waits 2 minutes for an answer. If nobody replies, the command is denied with a rewrite hint, so unattended sessions keep going. The deletion does not run by default when time runs out; it is refused.

A colleague of Farouk's who prefers no time limit on that prompt can turn the timeout off with an environment variable:

```bash
CLAUDE_CODE_DISABLE_DANGEROUS_RM_TIMEOUT=1 claude
```